**Measuring assisted form filling**

Four analytics events follow a customer through co-browsing help in the Form Completion Assistant quick start of the Zoom plugin (Anthropic's knowledge-work-plugins repository). A help request logs `form_help_requested` with form type and step. The agent's joining and leaving log `form_assistance_started` and `form_assistance_ended`. Submitting the form logs `form_completed` with a `hadAssistance` flag, computed from the stored session variable `sessionRef`, and the step count. All four go through a function that the app defines itself, `trackEvent`:

```javascript
trackEvent("form_assistance_started");
trackEvent("form_assistance_ended");
trackEvent("form_completed", {
  hadAssistance: sessionRef !== null,
  steps: currentStep
});
```